The `Dockerfile` of the MongoDB cookbook's self-hosted sandbox (anthropics/claude-cookbooks) defines the image used for each Claude Managed Agents session container. It pins the `ant` CLI, makes `/workspace` the working directory and starts the worker as its entrypoint:

```dockerfile
WORKDIR /workspace
ENTRYPOINT ["ant","beta:worker","run", …]
```

From there the CLI is responsible for heartbeat, backlog reconcile, SSE (server-sent events), the `bash`/`read`/`write`/`edit`/`glob`/`grep` toolset, and the force-stop of the work item on exit.